**Aren't Docfarm links just slide decks in a browser?**

No, slides are one of four presentation formats. The Docfarm plugin's listing in the Claude marketplace says links can be presented as slides, self-reading decks, A4 layouts or web portals. It adds that the presentation automatically matches the viewer's preferred way to consume the content. By the listing's account, then, how a shared Docfarm link appears follows the preference of the person viewing it, and a slide view is only one of the possibilities.